A stamp dealer's listing writer calls Claude Fable 5.2 and never says how hard the model should work. The developer has found Anthropic's per-session cache costs and can't tell whether they came from a cheaper, lighter setting than the one the app uses.

The control in question is effort, one of the Claude Platform levers that trade cost for intelligence. On the Messages API, Claude Fable 5.2 defaults to `high`, so requests that leave effort unset run there. Anthropic's cache duration measurement on Claude Fable 5.2 ran at that same default, giving figures such as $2.18 USD per 20-issue triage session with the 5-minute prompt cache and no pauses.

The effort level therefore matches, although the triage job differs from writing listings. If listings read well and costs are too high, the recommended step is to try lower effort on the same model.